**A stale model value that keeps returning in Claude Code**

A bad model name that reappears may have been stored by a Claude Code version earlier than v2.1.200. The model-ID check, which refuses unusable strings at switch time with "is not a recognized model id", leaves such previously saved values unrepaired, so the value has to be deleted from the places where the model is set. Those older versions accepted and saved an unrecognized string, then failed on the next request with the error "There's an issue with the selected model".